**Worked example: two valid cuts in a seven-message history**

A trip-planning assistant built on the Claude Messages API holds this history:

| Index | Role | Content |
| --- | --- | --- |
| 0 | `user` | Suggest a route |
| 1 | `assistant` | Route |
| 2 | `user` | Add a rest day |
| 3 | `assistant` | Revised route |
| 4 | `user` | List train times |
| 5 | `assistant` | Times |
| 6 | `user` | Pick hotels |

The developer wants keep-tail compaction, which summarizes the messages before a chosen cut point and resends the later ones word for word after the summary block. The feature is in beta, works on select models only, and needs the beta header `compact-2026-09-04`.

The app sends thinking blocks back to a model with preserved thinking, so the cut can't go just anywhere. Thinking in the kept turns stays valid only while the conditions for kept thinking hold, and one of them restricts the cut's position.

**Option A: cut before index 4.** This falls between an assistant reply (3) and the following `user` message (4), which satisfies the position condition. In the Python SDK:

```python
older, recent = history[:4], history[4:]
summary = client.beta.messages.create(
    model="claude-opus-5-6",
    max_tokens=16000,
    betas=["compact-2026-09-04"],
    messages=older,
    compaction={"type": "summarize"},
)
if summary.stop_reason == "compaction":
    history = [{"role": "assistant", "content": summary.content}, *recent]
```

**Option B: cut before index 5.** The request that produced the train times carried messages 0 through 4. A cut at the end of a request that was already made also qualifies. The compaction request carries exactly those five messages, and everything added afterward (5 and 6) is kept.

Either option settles only the position rule. The remaining conditions for kept thinking still have to hold, and the kept messages go back unchanged, thinking blocks included.